Every tool server for a food-delivery dispatch agent lives inside one managed Kubernetes cluster, yet the proxy insists their addresses are not private. The developer suspects broken DNS.

A likelier explanation involves how MCP tunnels on Claude Platform (research preview) validate upstream addresses. The proxy dials only RFC1918 ranges by default, and some managed Kubernetes distributions allocate the Service CIDR, the address block for cluster Services, outside RFC1918. One command tests this:

```bash
kubectl get svc kubernetes -n default -o jsonpath='{.spec.clusterIP}'
```

If the returned address falls outside `10.0.0.0/8`, `172.16.0.0/12`, and `192.168.0.0/16`, the developer looks up the cluster's Service CIDR and adds it to `upstream.allowed_ips`. Because setting `allowed_ips` replaces the RFC1918 default, any private ranges that other upstream MCP servers use go in the same list.